**Q: I assumed Claude Code's menus always need the arrow keys to move a highlight. Is that still how it works with a screen reader?**

No, screen reader mode changes that. In this mode, available in Claude Code version 2.1.181 or later, menus become numbered lists. You hear each option as its own numbered line, then type the number of the option you want and press Enter. To choose the second option in a list, for instance, you type `2` and press Enter. Yes-or-no prompts follow the same typed pattern: type `y` or `n`, then press Enter. To get this behavior for one session, start Claude Code with `claude --ax-screen-reader`.